Before her team adopts a set of Zoom coding instructions for Claude, Priya, an engineering manager at a language-tutoring company, asks a practical question: which release of the library were these instructions written against? Her tutors meet learners in a custom browser video room, and she wants to compare the guidance with what her app has installed.

The video-sdk/web skill answers this in its Document Version note. The skill belongs to the partner-built Zoom plugin for Claude in the anthropics/knowledge-work-plugins repository, and it states that it is based on Zoom Video SDK for Web v2.3.x. That SDK is the JavaScript library for custom video sessions in the browser, as opposed to embedded Zoom meetings.

Priya can therefore read the skill's advice, such as preferring `attachVideo()` over the deprecated `renderVideo()`, as written for the v2.3.x line, and check her project's installed version against that number.